**Rows, columns and the quality floor in a staircase-walk grid**

The staircase-walk grid arranges Claude configurations for a cost search. Each row is a model tier, ordered by capability, and each column is an effort notch, running from low to high. A quality floor, the minimum acceptable eval result, is pre-registered, meaning that it is fixed in advance. Cells that clear the floor form an upper-right region of the grid. The cheapest acceptable cell sits near the lower-left boundary of that region.